`$job['part']` fails in a bike repair shop's PHP booking tool. The developer already gets schema-shaped JSON from `claude-opus-5-6` through structured outputs, the Claude API feature that makes a response follow a JSON schema, but her decoding step produces an object where she wants an array.

With a raw schema in the Claude PHP SDK, reading the reply takes two steps. The JSON arrives as text inside a `\Anthropic\Messages\TextBlock` in `$message->content`, where `$message` is the value returned by `$client->messages->create()`. She locates that block with `array_find()` and throws an exception if there is none. Then she decodes the block's text with `associative: true`, which yields a PHP associative array.

```php
$textBlock = array_find($message->content, static fn ($block): bool => $block instanceof \Anthropic\Messages\TextBlock)
    ?? throw new \RuntimeException('Expected a text block in the response.');
$job = json_decode($textBlock->text, associative: true);
echo $job['part'];
```

The lookup succeeds because her schema lists `part` as a required string.